A greeting, a brainstorming session, a math problem or a question about a coding concept draws on knowledge that stays stable. So do creative writing, science fundamentals, established facts, and analysis of text the user has already supplied in the conversation. On the Claude API, `claude-opus-5-6` and other supported models handle these requests with a direct answer. No search takes place for them, even though the web search tool, `web_search`, is present in the request's `tools`.